Anthropic's case study on CodeWords, the workflow automation platform from Agemo, gave build times for two kinds of automation made with Claude. Simple automations went from 11 minutes to 115 seconds. Complex ones went from 25 minutes to 6 minutes, and the study explained that second drop largely by the smaller number of iterations needed to fix issues.